**Q: If the morning-plant-pulse engine can't work out a number, it writes 0 in `figures.csv`, correct?**

That is mistaken: a value that could not be computed reads `not computable`, never 0. The `figures.csv` file, written by `pulse_compute.py` in the morning-plant-pulse skill of Claude for Manufacturing, has one row per number, with these columns:

```
id, figure, value, unit, period, source, filter
```

This file is the figures block of the skill's Operations page, and the page's prose and every table quote it. The skill treats any number that appears on the page without a row in `figures.csv` as a defect.